`DeleteBatchInference` is the IAM action on Claude Platform on AWS for `DELETE /v1/messages/batches/{id}`, which removes a message batch. Stopping a batch is a different permission: `POST /v1/messages/batches/{id}/cancel` is authorized by `CancelBatchInference`. Neither action lets a principal see which batches exist, since `GET /v1/messages/batches` is mapped to `ListBatchInferences`. In a policy, each name follows the service prefix `aws-external-anthropic`, and CloudTrail classifies all three as Data events.